**Troubleshooting: memory files seem to vanish after moving an agent to another cloud platform**

*Symptom.* An agent that uses Claude's memory tool, which keeps files under `/memories` across conversations, moved from Amazon Bedrock to Claude Models on Google Cloud. Its first request for an old file comes back from the application's handler with an error:

```json
{
  "type": "tool_result",
  "tool_use_id": "toolu_01C4D5E6F7G8H9I0J1K2L3M4",
  "content": "Error: The path /memories/notes.txt does not exist",
  "is_error": true
}
```

*Rule out the old platform.* On the AWS side, the memory tool works on Amazon Bedrock, on Amazon Bedrock (bedrock-runtime) and on Claude Platform on AWS. All three offer it through the Messages API for all models.

*Rule out the new platform.* Claude Models on Google Cloud comes in an Anthropic-managed version and a Google-managed version, and each one supports the tool through the Messages API for all models. A move to Microsoft Foundry would have the same support.

*Rule out the model.* The tool's Messages API status is "Available", and that status covers all models, so a model change made during the move does not remove the feature.

*Where to look instead.* Check the storage behind the handler. The memory tool is client-side: Claude requests a file operation, and the application runs it against storage that the developer controls. If the new deployment points at an empty location, the earlier files are not there to read. Copy them over or point the handler at the original location.

*Related fact.* Client-side storage also describes the tool's data handling under zero data retention (ZDR): the developer controls how long memory data is retained. The tool is ZDR eligible, with restrictions that apply to Covered Models.